**New to this. What do I actually have to send when adding someone to a Workspace with the Claude API?**

The body of a request to Create Workspace Member, the beta endpoint at `POST /v1/organizations/workspaces/{workspace_id}/members`, has two parameters. The first, `user_id`, is a string containing the ID of the User you want to add. The second, `workspace_role`, is the role that the new Workspace Member will hold. A complete body looks like this:

```json
{
  "user_id": "user_01WxYzAbCdEfGhJkMnPqRsTu",
  "workspace_role": "workspace_admin"
}
```

Notice that the Workspace itself is not named here, since its ID goes in the URL. One limit applies to the role: `workspace_billing` is not an allowed value in this request.